**Transit map labels: readable on my monitor, not to Claude**

*I send an enormous subway map to Claude Haiku 4.5 and it fumbles station names. Should I just cut out the labels and send those?*

The map was probably shrunk. An image that's too large might be resized before Claude processes it, and text can become less legible as a result. Claude Haiku 4.5 is on the standard tier, capped at 1,568 px on the long edge and 1,568 visual tokens.

Consider resizing the map yourself, cropping it to the relevant area, or doing both, so the station names are legible and not too small. Don't send the labels alone, though: avoid cropping away key visual context, such as the lines linking the stations, purely to enlarge the text.